**I've just started in recruiting and keep writing offer letters from scratch. Does Claude Cowork have something that gives me a head start?**

It does. Add the Human Resources plugin to Claude Cowork and use its `/draft-offer` skill. That skill drafts the offer letter, including the comp details and terms. It also comes already structured to draft negotiation guidance for the hiring manager, so you get material for the person handling the conversation as well as the letter itself. Treat it as a starting point for your offer workflow; the plugin ships it alongside other recruiting skills. If your admin manages plugins and the Human Resources plugin isn't available yet, you can still ask Claude Cowork for an offer package with a plain prompt.